Fatima leads a data team and asked for a one-hour prompt cache lifetime in Claude Code. On one teammate's machine the request seems to have no effect, and she finds four different cache controls scattered across his shell profile and settings file.

Claude Code ranks them. `CLAUDE_CODE_PROMPT_CACHE_TTL`, which requires v2.1.242 or later and accepts only `5m` or `1h`, chooses the cache TTL (time to live) for the main conversation. It takes precedence over the `promptCacheTtl` setting and over the `ENABLE_PROMPT_CACHING_1H` variable. One control sits above it: `FORCE_PROMPT_CACHING_5M` overrides `CLAUDE_CODE_PROMPT_CACHE_TTL`.

So Fatima looks for `FORCE_PROMPT_CACHING_5M` first and removes it. If it lived in a settings file's `env` block, the removal takes effect the next time `claude` launches. She also tells the team that the API bills 1-hour cache writes at a higher rate.